**How would I write a `can_see_images(model_id)` helper for Claude models in Python? Total beginner with this API.**

Look the model up through the Models API and read its `image_input` capability, which is how vision support is named there. The true/false value is at `m.capabilities.image_input.supported`. Before reading it, confirm that `m.capabilities` is not `None`, because the whole object can be absent.

```python
def can_see_images(model_id):
    m = client.models.retrieve(model_id)
    if caps := m.capabilities:
        return caps.image_input.supported
    return None   # no capability data
```

Returning `None` in the last case keeps "no data" separate from "not supported". For Claude Opus 4.8, called with `"claude-opus-4-8"`, the record shows `image_input` as supported. Keep `.supported` on the end of the path and use dots throughout, since brackets raise `TypeError` on these objects.